**Where the RFQ issue date comes from**

The date on which a request for quote counts as issued, stored as `rfq_issued_at`, rests on the buyer's word: it is the first send that the buyer says they made, with their own date. Claude for Manufacturing handles it this way because its supplier-quote-request skill sends no supplier email itself. Asking it to "send them out" yields the drafts plus a line confirming that none went anywhere, and any approval the buyer gives is limited to the particular drafts and suppliers that were shown.